**Finding the sessions that hold a given memory store**

Sessions in the Managed Agents beta have a list of resources, and a `memory_store` can be one of them. To find which sessions have a specific memory store among their resources, call List Sessions on the Claude API (`GET /v1/sessions`) and pass that store's ID in the query string. The optional filter that takes it is named `memory_store_id`.

```
GET /v1/sessions?memory_store_id=<memory store ID>
```